**Permissions that do not follow the route table**

The usual rule on Claude Platform on AWS is that an API route maps to an AWS IAM action with the `aws-external-anthropic` prefix: `POST /v1/messages` needs `CreateInference`, for example. Two actions govern how a principal gets in rather than which route it calls, and one request header needs no action of its own.

`CallWithBearerToken` sits at the authentication layer. It allows a principal to authenticate with an API key, also called a bearer token, in place of AWS SigV4. Because it maps to no route, it is paired with the route-mapped actions that the key holder should perform. An application that sends messages with an API key therefore needs both `CallWithBearerToken` and `CreateInference`.

`AssumeConsole` is the second action without a route. It authorizes opening the Claude Console for the principal's organization by way of the AWS Console federation flow, with sign-in from the Claude Platform on AWS service page. It does not bind to a workspace ARN, so the granting statement uses `Resource: "*"`. Its reach is wide. A session with the Claude Console Admin role can read request metadata on the **Logs** page and can alter settings that lie outside IAM, including spend limits for the organization and for each workspace. Only principals who may see and act on the whole organization should hold `AssumeConsole`.

The `anthropic-beta` header adds nothing to a policy. The action that authorizes a route also authorizes requests to that route which carry the header. The application above can call a beta variant of `POST /v1/messages` under the same `CreateInference` grant.